# From template file to .skill package: the ppt-template-creator sequence

The `ppt-template-creator` skill in the anthropics/financial-services repository (financial-analysis plugin) turns a PowerPoint template into a reusable skill over seven steps, in this order.

**Step 1, handover.** The user provides the template as a .pptx or .potx file.

**Step 2, analysis.** Layouts, placeholders and dimensions are extracted. The python-pptx code opens the file with `Presentation(template_path)`, iterates over `prs.slide_layouts` and each `layout.placeholders`, and reads `placeholder_format.idx`, `placeholder_format.type`, `left`, `top`, `width` and `height`. Precision here is labeled critical, since placeholder positions set the content area boundaries. Four measurements get documented: the title position, the subtitle or description line, the footer and source placeholders, and the content area lying between subtitle and footer.

**Step 3, initialization.** A separate skill, `skill-creator`, sets up the skill structure. It is also the reference for general skill-building best practices, which leaves ppt-template-creator to concentrate on PowerPoint-specific patterns.

**Step 4, adding the template.** The .pptx is copied to `assets/template.pptx`.

**Step 5, writing SKILL.md.** The measurements from step 2 fill in a prepared template. The file records the template's width, height and layout count. It contains a Key Layouts table (index, name, use), a Placeholder Mapping table for each layout (idx, type, position, use) with exact positions, and a Content Area Boundaries section. Its description aims the new skill at company-branded pitch decks, board materials or client presentations.

**Step 6, validation.** A sample presentation is generated to validate the skill.

**Step 7, packaging.** `skill-creator` is used a second time, to package the result into a .skill file.